A job that closes the books as soon as the data looks refreshed past month-end can lock in incomplete figures. Claude Platform's Usage and Cost Analytics API (beta header `analytics-usage-cost-2026-08-24`) has no set day on which a month becomes final, and rows that add up don't establish completeness either. The same caution covers the refresh timestamp, `data_refreshed_at`, spelled `dataRefreshedAt` in Java and PHP and `DataRefreshedAt` in C# and Go.